**Installing a plugin at user scope from inside Claude Code**

On Claude Code v2.1.339 or later, you can install a plugin at user scope from an interactive terminal session by typing its name qualified with its marketplace:

```text
/plugin i name@marketplace
```

Dropping the `@marketplace` part changes the result: you are taken to the plugin's details on the **Discover** tab of the plugin panel. Dropping the argument entirely just brings up **Discover**. All three are forms of `/plugin install`, which `i` abbreviates.